**The shape of "Building with the Claude API" on Claude Academy**

"Building with the Claude API" is a course on Claude Academy for learning to work with Claude through its API. It is organized into topic modules that run in this order:

1. Accessing Claude with the API
2. Prompt evaluation
3. Prompt engineering techniques
4. Tool use with Claude
5. RAG (retrieval augmented generation) and Agentic Search
6. Features of Claude
7. Model Context Protocol (MCP)
8. Anthropic apps - Claude Code and computer use
9. Agents and workflows

Eight quizzes are spread through the course, and it closes with a final assessment and a completion badge.

The sixth module, "Features of Claude", has lessons on extended thinking, image support, PDF support and citations. Prompt caching gets three lessons: "Prompt caching", "Rules of prompt caching" and "Prompt caching in action". The last lesson is "Code execution and the Files API". A quiz of about 5 minutes follows it, and that quiz is number five of the eight.

The two closing modules cover Anthropic's apps and then agent design. The Anthropic apps module includes "Claude Code setup", "Claude Code in action" and "Enhancements with MCP servers". The "Agents and workflows" module presents three kinds of workflow (parallelization, chaining and routing), continues with "Agents and tools" and "Environment inspection", and then compares the two approaches in "Workflows vs agents". Its quiz comes just before the final assessment.